**Claude Opus 5.5 Compared with Claude Opus 5: Turns and Speed**

Anthropic says Claude Opus 5.5 can need fewer turns than other models to finish the same task. How it compares with Claude Opus 5 depends on the kind of work.

**On a well-scoped task.** The two models come out close. Addy, writing in "The cost of a task on Opus 5.5", put it this way: "On a well-scoped task, both models finish in about the same number of turns, and the price cut is all you get." Anthropic agreed that simple, short and mechanical tasks take the same number of turns.

**On an open-ended task.** Addy expected the widest gap here, "where a model can spend many turns on the wrong idea." Anthropic likewise said that longer, harder tasks offer Opus 5.5 more potential to avoid burning tokens on the wrong approach. This matters for cost because, in Anthropic's view, an eliminated turn is even more cost efficient than a cached token.

**In one customer's results.** Zeta Labs saw fewer turns and tool calls per task with Opus 5.5 than with Opus 5. Its cost was nearly half, and it completed twice as many of its hardest tasks. Anthropic warned that the reduction in turns won't hold for every task.

**In output speed.** Anthropic reports that Opus 5.5 produces output more than 30% faster than Opus 5. The benefit is less waiting on long runs; faster output does not lift the cache hit rate or cut token use.

Addy's caution applies to any estimate of the gap: "No single number holds for every codebase, so measure it."